**Running Claude Opus 5.5 in fast mode on an Azure-hosted deployment**

A team whose Claude Opus 5.5 deployment is hosted on Azure can use fast mode with it. The platform that provides this is Claude in Microsoft Foundry, which gained the feature on October 15, 2026. The announcement names one model, Claude Opus 5.5, and one kind of Foundry deployment, the kind hosted on Azure, so both conditions define where this support applies.